**Our Jest config uses jsdom everywhere. I assumed the Anthropic TypeScript SDK runs under any Jest setup, and I also planned to reuse it in our React Native app. Fine?**

Neither plan is supported at this time. The Anthropic TypeScript SDK (`@anthropic-ai/sdk`), which calls the Claude API, works with Jest from version 28 onward, but only when the tests run in Jest's `"node"` environment. The `"jsdom"` environment is unsupported, so tests that exercise the SDK belong in `"node"`, even if the rest of your suite stays on `"jsdom"`.

React Native is also not a supported runtime for the Anthropic TypeScript SDK at this time. If you are interested in it, the place to say so is the `anthropics/anthropic-sdk-typescript` GitHub repository, where you can open or upvote an issue about other runtime environments.